**Replace key** is the option to select when a site rejects an API key that you saved for Claude Science, the beta feature available on paid Claude plans. It lets you paste a new key in place of the old one. A rejection has two likely causes: the saved key may have expired, or it may not permit the action that Claude asked the site for.